`azure_key_vault` is the `secret_store.type` value that makes Azure Key Vault the holder of vault credentials for a self-hosted Claude Managed Agents server. Two more settings become required with it. `secret_store.vault_url` gives the key vault's URL, for example `https://my-vault.vault.azure.net`, and no other store type uses that key. `secret_store.prefix` gives the start of the name of every secret that the server creates, and with this store its final character must be `-`. Neither setting has a default.